A graduate student wants to stream her fluid simulation into the lab's weekly Zoom call from a Windows C++ program. She put her whole sending loop inside the function that runs when the meeting is ready for video, and now nothing reaches her colleagues.

That function is a callback, which the Zoom Meeting SDK for Windows calls in her code. According to the send-raw-data guide in the Zoom plugin (anthropics/knowledge-work-plugins repository), frames not sending is caused by blocking inside a callback: sending frames there blocks the SDK. The fix is to send the frames from a separate thread. For a virtual camera implementing `IZoomSDKVideoSource`, the guide's pattern is:

```cpp
void onStartSend() override {
    std::thread([this]() { SendFrames(); }).detach();
}
```

`onStartSend` is called when the SDK is ready for frames. It launches the thread and returns, while `SendFrames`, a method of her own class, holds the loop.